# How to connect a language server that has no official Claude Code plugin

Anthropic's official marketplace lists code intelligence plugins for languages such as Go, Python, Rust and TypeScript. A language missing from that set can still be connected to Claude Code through the Language Server Protocol (LSP), provided you have a language server for it. With the server running, Claude gets the same two gains: diagnostics after it edits files, and code navigation by symbol.

1. Install the language server binary and confirm that it's on the `PATH` of the shell you start `claude` from.
2. Create a plugin that contains an `.lsp.json` file. The file states the command that starts the server and the file extensions the server handles.
3. Make the plugin available, either by loading it with `--plugin-dir` or by publishing it to a marketplace.
4. In a terminal session, have Claude edit a file with one of those extensions. The server starts on the first such edit. Cloud sessions don't start plugin language servers, so they can't be used for this test.

Three problems are known for code intelligence plugins:

* **The server doesn't start.** Either Claude never reports diagnostics for the language, or the **Errors** tab of `/plugin` shows `Executable not found in $PATH`. That row names the binary to install.
* **Memory use climbs.** This happens while the server indexes the project.
* **Monorepo false positives.** Diagnostics flag imports as unresolved even though they aren't.